Stitching drone footage of a quarry into one 3D model takes up to 70 minutes. The mining company's assistant quits after half an hour of quiet and marks the job as stopped. Its developer copied two constants from Anthropic's Python tutorial for async tools (background tool calls on the Claude Messages API) and assumed that they were fixed:

```python
MAX_WAIT_SECONDS = 600
MAX_IDLE_SECONDS = 1800
```

Both numbers are the tutorial program's own choices. `MAX_WAIT_SECONDS` limits one wait and is passed to the wait tool as `max_wait_seconds`. `MAX_IDLE_SECONDS` limits how long the loop waits for a running call after Claude ends its turn. If nothing finishes in those 30 minutes, the loop ends and cleanup stops the work.

The second limit should be longer than the slowest tool takes. For 70-minute stitching jobs, which last 4,200 seconds, this value clears the bar:

```python
MAX_IDLE_SECONDS = 5400
```